**Code review flagged my agent config because the advisor block has no caching option. Did I forget something?**

You didn't. For the advisor in Claude Managed Agents (beta), the model that a session's primary thread consults for guidance, prompt caching happens automatically on the advisor's side, with no setting to turn on or tune. An enabled `advisor` setting holds exactly two fields, `type` and `model`, so this block is complete:

```json
{
  "type": "multiagent_20261001",
  "advisor": {"type": "enabled", "model": "claude-opus-5-6"}
}
```

Your reviewer may be thinking of the advisor server tool on the Messages API, which is configured differently. The Managed Agents setting has no `caching`, `max_uses`, or `max_tokens` field. Advisor models aren't available on Amazon Bedrock.